Someone looking for instruction on the STDIO and StreamableHTTP transports of the Model Context Protocol (MCP) will find five related lessons on Claude Academy. Three deal with StreamableHTTP: "The StreamableHTTP transport", "StreamableHTTP in depth", and "State and the StreamableHTTP transport". Two others come before them, namely "JSON message types" and then "The STDIO transport". Together these five lessons make up the part called "Transports and communication" in the course "Model Context Protocol: Advanced Topics".